**Reading a field from Claude's tool input in JavaScript**

*I hold the tool input as a JSON string and need one URL from it. A quick regex would be less code. Any reason not to?*

Yes: parse it instead. Never run raw string matching on serialized tool input, because JSON escaping, specifically of Unicode characters and forward slashes, differs between Claude model versions. A pattern that fits one version's output can miss on a newer model. Parsing resolves the escapes and costs a single line:

```javascript
const serialized = '{"url": "https:\\/\\/example.com\\/a"}';
const input = JSON.parse(serialized);

console.log(input.url === "https://example.com/a"); // true
```

URLs are full of forward slashes, so they are directly affected. Python applications calling the Claude API should do the same with `json.loads()`, then read and compare the parsed fields.